# Usage bundles in Claude: prepaid credits at a discount

Every paid Claude plan covered here comes with included usage. Once you go past the plan's limits, you can keep working by spending usage credits. A usage bundle is a way to buy those credits ahead of time for less: pre-purchasing a bundle saves up to 30% compared to standard usage credit rates, and the discount grows with the size of the bundle.

Four plans offer usage bundles: Pro, Max, Ultra, and Team.

## One balance for all products

Bundle credits are not assigned to a particular app. The balance is a single pool, and it applies across:

- Claude
- Claude Desktop
- Claude Mobile on iOS and Android
- Claude Code
- Claude Cowork
- third-party products that use your Claude account

Someone who writes in Claude Desktop in the morning and works in Claude Code in the afternoon therefore has no need to buy one bundle per product. Both draw from the same balance.

## When the balance is spent

A bundle sits behind the plan's included usage and does not take its place. The included usage works exactly as it did before the purchase. Bundle credits come into play only after you have exceeded your plan's limits and are using usage credits.

The balance is shown in the usage dashboard, where it draws down as you use Claude beyond those included limits. A subscriber who stays within the plan's limits spends nothing from the bundle, while one who regularly passes them sees the balance fall.